Staff at a furniture retailer ask Claude about warehouse stock through inventory MCP servers, which are reached over a research preview MCP tunnel in Claude Enterprise. One afternoon the on-call engineer sees the tunnel clients disconnect, though nobody deployed anything. A message then arrives from an Owner: the credential shown on the tunnel's page as **Beta token** had turned up in a public ticket, so the Owner rotated it.

The two events are connected. Rotating an MCP tunnel's Beta token disconnects the tunnel clients that use that token, so the drop is the expected result of the Owner's action.

The Owner chose correctly, because a Beta token has no **Revoke** and rotation is the response when it could be exposed. The Owner also needs to contact the retailer's Anthropic account team, which is the other half of handling an exposed Beta token.